**Latency benefit of the 1-hour cache duration**

The 1-hour prompt cache duration on the Claude API affects response time as well as cost. In Anthropic's triage measurements with pauses inserted between turns, Claude Sonnet 5 and Claude Opus 5 answered the first turn after a pause with warm-cache latency, meaning the speed of a request whose prefix is already cached. The finding was reported for those two models.